**A pre-upgrade checklist for a fitness coaching app**

Before switching a workout-planning app from Claude Sonnet 5 to Claude Sonnet 5.6, a developer wants to know which assumptions in the code and the budget survive.

Three do: both models have a 1M-token context window, 128K max output, and base prices of $2 input and $10 output per million tokens. Four need another look:

| | Claude Sonnet 5 | Claude Sonnet 5.6 |
| :-- | :-- | :-- |
| Adaptive thinking | On by default | Always on |
| Default `effort` | `high` | `medium` |
| Knowledge cutoff | January 2026 | October 2026 |
| Cache read, share of base input price | 10% | 5% |

Adaptive thinking lets the model decide how much to think, steered by `effort`. The app never sets that parameter, so on the Claude API its requests would shift from `high` to `medium` after the switch unless the developer sets a level explicitly.